**Do I have to pick one Claude model for my whole app? I'm new to this and assumed it was one model per project.**

No. Claude Platform applications can use a multimodel strategy, which pairs a lower-cost model with a frontier model (a highly capable one) instead of sending all the work to a single Claude model. The pairing is arranged so that most tokens are billed at the lower-cost model's rate.

Two patterns are common. In one, an executor model escalates hard decisions to an advisor model. In the other, an orchestrator model delegates bulk work to lower-cost worker models. Anthropic's guide "Optimizing for cost and intelligence" covers both strategies, along with measured examples and implementation options.